To make a service account an admin of a workspace from the command line, post its ID and the role `workspace_admin` to the Claude API, with the workspace ID in the URL. The bearer value has to be an `org:admin`-scoped OAuth access token, not an Admin API key, and `anthropic-version` may be left out.

```bash
curl https://api.anthropic.com/v1/organizations/workspaces/$WORKSPACE_ID/service_accounts \
    -H 'Content-Type: application/json' \
    -H 'anthropic-version: 2026-10-21' \
    -H "Authorization: Bearer $ANTHROPIC_API_KEY" \
    -d '{"service_account_id": "svac_01SDCCSbTxrXDpWc1phhtcfK", "workspace_role": "workspace_admin"}'
```

The endpoint this command calls is Create Service Account Workspace Member.